The `cma-server` binary of self-hosted Claude Managed Agents sits at a different path in each deployment, which changes how you call `check-mail` to send a test email.

Kubernetes, where names can differ if the values file has `earlierNames: true`:

```bash
kubectl -n cma-server exec deployment/cma-server -- /usr/local/bin/cma-server check-mail \
  -config /etc/cma-server/config.yaml -to user@example.com
```

Docker Compose, with `linux_arm64` replacing `linux_amd64` on an Arm host:

```bash
docker compose exec cma-server /opt/cma-server/bin/linux_amd64/cma-server check-mail \
  -config /etc/cma-server/config.yaml -to user@example.com
```